**I thought Claude Managed Agents was all-or-nothing: either Anthropic runs everything or we do. A colleague says there's something in between. Who's right?**

Your colleague is right. Claude Managed Agents offers three hosting options, which differ in who runs the sandboxes (where the agent's tools execute), the service (API, agent loop and storage) and the model:

| Option | Sandboxes | Service | Model |
| --- | --- | --- | --- |
| Cloud sandboxes (default) | Anthropic | Anthropic | Anthropic |
| Self-hosted sandboxes | You | Anthropic | Anthropic |
| Self-hosted Managed Agents | You | You | Anthropic, or a provider that you choose |

The middle option is self-hosted sandboxes. Even in the third option, the model runs at Anthropic or at your chosen provider, and it is the only option that gives you that choice.